**List of causes for `mcp_authentication_failed_error`? Writing a runbook.**

There are three. In Claude Managed Agents (beta), a `session.error` event of this type means authentication with a Model Context Protocol (MCP) server failed because:

1. The server refused the credential taken from the vault attached to the session.
2. The server demanded authentication, and no matching credential was configured.
3. An OAuth token refresh failed.

For the second cause, compare the credential's `mcp_server_url` with the server's `url` in the agent's `mcp_servers`, since credentials are matched by URL and a different path, subdomain or non-default port prevents a match. Network errors and timeouts are reported under another type, `mcp_connection_failed_error`.